Checking an email for broken or unsafe links, Outlook fallbacks and accessibility can be done with no message being sent. One skill in the Claude marketplace plugin Email Design & Copy - Automations.app runs those checks on email HTML, along with responsive layout, asset handling, copy consistency, preheader and marketing footer readiness. That send-nothing review skill is called `qa-email-html`.